**Why your consults may be far shorter than the benchmark's**

A team that sees about 1,500 tokens per consult, well under the ~4,200 to 5,900 that Anthropic measured without a cap, is seeing a normal figure. Lighter workloads typically produce 1,400 to 1,800 tokens of advice, and the higher numbers came from hard reasoning tasks. Those benchmark figures for `max_tokens` on the beta advisor tool (`advisor_20260301`, where an executor model asks a stronger advisor model for guidance) help estimate proportional savings. They do not predict advisor output for every kind of task.